Inspecting a Claude Managed Agents session in a terminal often means looking back through the transcript and checking what tools received and returned. In the `ant` CLI's `ant beta:sessions connect` view, moving through earlier output is done with PgUp and PgDn, and going upward suspends the live follow until End is pressed. Token usage, status events, and tool inputs and results can be shown from launch with `-v` (long form `--verbose`), or switched on and off at any point with Ctrl+O.